Key hashes in `axt-verify` output, each 8 hex digits, help diagnose a signature failure on a checkpoint of the Access Transparency transparency log (beta). The tool prints one for every signature on the served checkpoint and one for the trusted key whose signature is missing or invalid. Find the ECDSA key that Anthropic's published fingerprints list as signing on the run date; on a planned rotation's switch date, old or new applies, whichever the checkpoint names. If the checkpoint has that hash and the tool trusts another ECDSA key, install the release carrying the signing key. Anything else, an unlisted hash included, is a security finding.